**Comparison: the two customer problems Atlassian wants to keep solving**

According to Anthropic's customer case study on Atlassian, where the company takes AI agents next depends on two customer problems, workflows and context. The quotations come from Sherif Mansour, Atlassian's Head of AI.

| | Workflows | Context |
|---|---|---|
| What Mansour said | Customers run "billions, with a B, of workflows in Jira and Confluence." | Context is "really just the knowledge they have everywhere." |
| Why it matters | The workflows are already in place, so the opportunity lies in particular steps within them. | Mansour called it the most sustainable differentiation any company can have. |
| Specifics | An agent at the right step can deflect a ticket, surface a lead, or shorten a task. | His claim is conditional on two trends, described below. |

Mansour's point about context rests on an assumption that he stated openly. He supposed that all customers, and Atlassian itself, have access to more intelligence every year, and that its cost drops over the same period. Under those conditions, he argued, the most sustainable thing that sets a company apart is its own context.

The case study also records why Atlassian put Claude behind the workloads where a wrong answer costs the most. In Mansour's view, the Claude models follow complex instructions more consistently, "especially where quality and trust matter a lot." He made that statement about the Claude models in general and did not single out a version.